**Q: I've never built a website and I'm a bit nervous about it. What would the steps look like in Hostinger Horizons?**

Hostinger Horizons, the Claude-powered website and app builder from Hostinger, is built around what Head of Product Dainius Kavoliunas calls a "no code, no wait" promise. Anthropic's case study lays out the flow. You start by describing your idea in your own words. Within minutes you receive a unique, fully functional website with professional copy, optimized layouts, and thoughtful design. You can then iterate with the Horizons agent to refine the result. Once you are satisfied, you publish the new website with a single click.